**Q: I'm writing the reconnect handler for our event stream consumer. In what cases can self-hosted Claude Managed Agents 0.20.0 hang up without telling me?**

Two cases close the stream with no error on the client side:

- **Idle stream:** Releases after 0.16.0 close it once 10 minutes pass without an event. The agent's turn might still be running.
- **Expired sign-in:** Releases after 0.17.0 close it 1 minute after a single sign-on token expires. The turn continues.

One recovery path handles both. Reconnect, using a fresh token if the old one has expired, and then list the session's past events to pick up whatever arrived during the gap. A clean close alone doesn't tell you that the turn finished.